A company that sells a contract-review tool built on the Claude API has a dozen business customers asking that their prompts not be stored. Anthropic has told the vendor that these customers must apply to Anthropic directly. The lead developer wonders whether she should gather their details in a spreadsheet and forward it.

A spreadsheet isn't the route. On Claude Platform, when Anthropic tells a vendor that its customers, called end customers, apply directly for zero data retention (ZDR) on Covered Models, each end customer applies for itself. The vendor sends an enrollment link, and the end customer uses it to apply in the Verification Portal at portal.anthropic.com. Anthropic reviews each application, which can take several weeks, so the developer should tell customers to expect that wait.